A Claude Code plugin that needs structured values and free text in one place can keep both in a `.claude/plugin-name.local.md` settings file. The values go at the top as YAML fields enclosed by `---` lines, for example `numeric_field: 42`, `boolean_field: true` or `list_field: ["item1", "item2", "item3"]`. Below them sits a markdown body, separately extractable and useful for prompts, documentation or additional context. How to read these files from bash is covered in `parsing-techniques.md`, a reference of the plugin-settings skill in the plugin-dev toolkit, which Anthropic keeps in its claude-plugins-official repository on GitHub.